**Can Claude look at a screenshot?**

Yes. A developer who wants Claude to describe a PNG screenshot or a WebP product photo can include it in a Messages API request alongside a text question. PNG and WebP correspond to the media types `image/png` and `image/webp`, and `image/jpeg` and `image/gif` are supported too. The picture can travel as encoded data, using the `base64` source type, or by reference, using the `url` source type. This Claude API capability of reading both text and images is called vision.